List Slack Channels in the Claude Tag API holds only the Slack channels that are set up. A workspace can contain other channels, and those are missing from the result, so an audit built on channel lists doesn't see every channel in the workspace. An audit calls it once for each workspace, sending Slack's own workspace ID from `slack.workspace_id`. The Claude Tag API is in beta and open to Claude Enterprise organizations only.